Setup of a Claude for Work plan account (Team or Enterprise) is the point at which details about data access and control are shared with the member. Under these arrangements, the organization's designated Primary Owner manages the member's account and associated data, can request access to user data through data exports, and can remove the member's access if necessary.